**Fetching file details through a Foundry resource**

Someone who has a Foundry resource name in `ANTHROPIC_FOUNDRY_RESOURCE` and a key in `ANTHROPIC_FOUNDRY_API_KEY` can look up a file's metadata with the curl command below. The key travels in a header named `api-key`, and the resource name becomes the first part of the host.

```bash
curl https://$ANTHROPIC_FOUNDRY_RESOURCE.services.ai.azure.com/anthropic/v1/files/$FILE_ID \
    -H 'anthropic-version: 2026-10-21' \
    -H "api-key: $ANTHROPIC_FOUNDRY_API_KEY"
```

The command is the Microsoft Foundry version of Get File Metadata, the Claude API endpoint at `GET /v1/files/{file_id}`.